William Almeida, CRO at micro1, described what the company's Claude-powered interviews are meant to do for candidates. In Anthropic's case study he is quoted as saying: "We want to give everyone a voice. We know that there are tons of talent that can't sell themselves properly, so we give them the opportunity to define the areas they excel at."